`role_ids` and `rbac_group_id` are the replacement fields for RBAC (role-based access control) groups of Claude Enterprise organizations on API version `2026-10-21`. Creating, listing, retrieving or updating a group returns `role_ids`, and the older `roles` field is not included. Listing, adding or removing a group member returns `rbac_group_id`, and the older `group_id` is not included. No error flags either removal. The SDKs expose these groups as `.rbac_groups` under `client.beta.organization`.